Hollis runs Claude Code in `bypassPermissions` mode inside throwaway containers that are rebuilt after each job. A cleanup step still stops to ask before a risky delete, and nobody is there to answer.

In Claude Code v2.1.311 or later, setting `CLAUDE_CODE_EVEN_MORE_DANGEROUSLY_SKIP_PERMISSIONS` to `1` runs dangerous `rm` commands with no prompt in `bypassPermissions` mode. This removes a safety prompt for destructive deletes, so Hollis should weigh what the session could erase before using it. There are also cases in which that prompt stays on despite the variable.

It has to be set in the environment that launches Claude Code:

```bash
export CLAUDE_CODE_EVEN_MORE_DANGEROUSLY_SKIP_PERMISSIONS=1
```

Putting it in the `env` block of a settings file does nothing, because Claude Code ignores it there.